**Custom insights (smart report section)**

Custom insights is the part of a smart report that shows answers to the questions your organization added. Claude answers these questions for every analyzed session. Each answer is displayed with its share of sessions and its share of spend, and selecting a bar shows the sessions behind that answer. Smart reports, which analyze how a team uses Claude, are available on Claude Enterprise plans.